**Does Claude Code's fast mode check ignore my HTTP proxy the way it ignores `ANTHROPIC_BASE_URL`?**

No, it treats the two differently. On the Anthropic API, Claude Code sends a request to `api.anthropic.com` to learn whether your organization can use fast mode, the high-speed configuration toggled with `/fast`. That request disregards `ANTHROPIC_BASE_URL`, but it does travel through an HTTP proxy that you've configured.

A network block therefore breaks the check only when `api.anthropic.com` can't be reached even through the proxy. A proxy can cause a different problem, though. If it intercepts the check and answers with its own page, such as an HTTP 200 block page, Claude Code reads that as your organization having disabled fast mode. Setting `CLAUDE_CODE_SKIP_FAST_MODE_ORG_CHECK=1` skips the check in that case.